A company that wants to build production-grade AI agents and deploy them at scale has to deal with secure sandboxing, authentication and tool execution. Anthropic says it handles those three things for the customer in its suite of composable APIs for building and deploying such agents. The suite is called Claude Managed Agents.